**`/rc:status`**

`/rc:status` is a slash command in the RevenueCat plugin for Claude Code, the plugin for managing a RevenueCat in-app purchase backend. Running it gives a quick overview of the project configuration. The overview reports counts and health indicators for four categories: apps, products, entitlements, and offerings.

```
/rc:status
```